`tool_choice` in a Messages API request to Claude Opus 5.6 (`claude-opus-5-6`) should have type `auto` or `none`, and `auto` is the default. Any other type can return a 400 error. The parameter is named `toolChoice` in the Java and PHP SDKs and `ToolChoice` in C# and Go. Since the parameter can't force a tool call on this model, a developer who wants one asks for it in the prompt.